Dmitri edits a newsroom's features desk and has muted more than one chatty Slack bot. When a colleague proposes adding an AI assistant to the desk's channel, his first question is whether it will comment on everything.

Anthropic says it designed Claude Tag, its product that adds Claude to a Slack channel, to avoid that. In an article dated August 13, 2026, the company stated its view in one sentence: "An annoying agent is worse than an unhelpful one." It built Claude Tag to speak up only when it is useful, and in most channels, on most messages, that means saying nothing.

Silence is one of the four moves Claude can choose after reading the channel's context, and it is the choice when nothing is called for. Dmitri can expect long quiet stretches as intended behavior.